Diego, an outside contributor, is extending an automated job that calls Claude, and the new step has to download something from a server the job has never contacted. He needs to know where the project decides which servers such jobs can talk to.

For the GitHub repository anthropics/claude-agent-sdk-typescript, the answer is the network allow list at `.github/egress-firewall.yaml`. It lists the hosts that jobs calling Claude may reach, besides any hosts that GitHub's firewall allows by default. Those jobs run on `ubuntu-24.04-firewall`, a GitHub-hosted runner that filters outbound network traffic, and the allow list names what they may contact through it. The repository's `CLAUDE.md` says to follow the header of `.github/egress-firewall.yaml` when adding a host, so Diego reads the header at the top of that file before he makes his entry.